**Are all Claude fallback credit token errors 400s?**

*My handler treats anything starting with `fallback_credit_token:` as a bad request on my side. Then I saw one arrive with status 529. What's that?*

One token error isn't a 400. This message comes as a 529 `overloaded_error`:

```text
fallback_credit_token: redemption temporarily unavailable
```

It means the API can't check the token at the moment. The other token errors in the fallback credit beta, such as an expired or malformed token, are 400 `invalid_request_error` responses. So the prefix tells you that the error concerns the token used to claim the cache credit on a refusal retry, but it doesn't tell you the status. Handle the 529 separately by sending the same request and token again within the 5 minutes.